Aisha is writing test data for a support team's call-analysis service and needs to know what Zoom sends when a meeting's live feed begins.

The Zoom plugin for Claude shows the webhook for RTMS, Zoom's live media streaming flow. For both `meeting.rtms_started` and `webinar.rtms_started`, the `payload` carries `account_id`, and `payload.object` contains `meeting_id`, `meeting_uuid`, `host_id`, `rtms_stream_id`, `server_urls` and `signature`. The `server_urls` value is a `wss://` address, which the client uses to open the signaling WebSocket. The plugin's meeting example looks like this:

```json
{
  "event": "meeting.rtms_started",
  "payload": {
    "account_id": "abc123",
    "object": {
      "meeting_id": "123456789",
      "meeting_uuid": "AbC123...",
      "host_id": "user123",
      "rtms_stream_id": "stream123==",
      "server_urls": "wss://rtms-sjc1.zoom.us/...",
      "signature": "pre_computed_signature"
    }
  }
}
```

For a webinar fixture, Aisha changes only the event name, because the fields are the same.